A tax preparer has a client who sold digital assets throughout the year and keeps records in TRES Finance. He needs the profit on each sale and a total for the year.

For tax filing or capital gains, the tres-report-advisor skill in the TRES Finance plugin for Claude Code recommends Realized Gains & Losses, whose API type is `EXTENDED_RAW_TRANSACTIONS`. The report fits because it has realized gains per transaction, and its Summary Per Year tab gives annual totals. The preparer reads the per-transaction gains for each sale and opens Summary Per Year for the yearly figure.

If an auditor needs lot-level detail, the skill adds Cost Breakdown (`COST_BREAKDOWN_RAW_TRANSACTIONS`), which pairs transactions with a per-lot breakdown of COGS, the cost of goods sold.